Developers who want shorter waits from an application built on the Claude API arrive with different amounts of direction. Some know the exact experiment ("try caching and a smaller model"), some have a number to hit ("p90 under 10 s"), some have one question or want a handful of links, and some would leave a search running on a budget while they are away. Others supply nothing at all. One workflow covers each of these starting points and judges latency per completed task: the `/claude-api latency-optimize` subcommand.